**I searched the Claude Code debug log for `settings.read` and none of the known error lines explain anything, yet the key my mod returns still has no effect. What's left to try?**

Look at the mods that run before yours in Claude Code, and check whether one has a `settings.read` hook that changes the same key. If you find one, turn that mod off, or ask your administrator to do so if your organization deployed it. If no hook changes the key, set it in a settings file. This assumes that the key is neither permission rules nor `env`, which don't take effect from a `settings.read` hook, and that you've checked which mods get `settings.read` and from which version.